`ssh -G` followed by a host name tests whether the OpenSSH client accepts a user's `~/.ssh/config`, which matters because Claude Desktop SSH connections from Windows fail when `ssh` rejects that file. Run it as the user in a Command Prompt window, substituting your own host:

```
ssh -G build01.corp.example.com
```

Output showing the host's settings means that `ssh` accepted the file. If the client in use isn't the first `ssh` on the `PATH`, call it by its full path.